**Comparing what each connected tool gives `/standup`**

The `/standup` skill, defined in engineering/skills/standup/SKILL.md in the Engineering plugin of Anthropic's knowledge-work-plugins repository, builds a standup update from a user's recent activity across their tools. What Claude can collect depends on which connectors, meaning links to outside tools, are available. The skill calls the connected state "supercharged" and refers to tool categories with placeholders such as `~~source control`, `~~project tracker` and `~~chat`.

**Source control** covers code. When it is connected, Claude is told to pull recent commits along with PRs that were opened, reviewed or merged, and to summarize the code changes at a high level.

**A project tracker** covers tickets, and it looks in two directions. Claude pulls tickets that were moved to "in progress" or "done," and it also shows upcoming sprint items.

**Chat** covers conversation. Claude scans for relevant discussions and decisions, then flags threads that need the user's response.

**CI/CD** appears in the skill's overview of supercharged mode, where it adds build and deploy status. Unlike the other three categories, it has no separate list of instructions under the heading "If Connectors Available."

Each set of instructions is conditional on its own connector being present. For unfamiliar placeholders, or to check which tools are connected, the skill points users to the file CONNECTORS.md.